The reg-feed-watcher skill of Anthropic's claude-for-legal regulatory-legal plugin has new feeds recorded in the user's regulatory-legal CLAUDE.md. According to its source catalog, a feed that has been found and validated goes under "Feed configuration → Direct regulator feeds" with four details: source name, URL, format and what it covers. If no feed exists, the entry goes under "Sources without feeds" instead, along with a decision among manual checking, email and change detection.